# Decision guide: choosing a Claude Code hook event for prompts, commands and skills

Four hook events sit near the point where a prompt or skill enters a Claude Code session. The right one depends on what needs to be intercepted.

| Goal | Event |
| :- | :- |
| Check or reject a submitted prompt | `UserPromptSubmit` |
| Act on a command someone typed, as it expands | `UserPromptExpansion` |
| Act when Claude calls the `Skill` tool | `PreToolUse` matching `Skill` |
| Act on shell commands a skill runs while loading | `PreSkillShellCommand` (v2.1.332 or later) |

**Gating `/deploy` behind an approval file.** Choose `UserPromptExpansion` with a matcher of `deploy`, and block unless the file exists. The event runs between the typing of a command and the arrival of its expanded prompt at Claude.

**Attaching a checklist to a review skill.** The same event fits: match the skill and return the team's checklist as `additionalContext`.

**Logging which commands users invoke.** Again `UserPromptExpansion`. A `PreToolUse` hook on `Skill` would miss them, because typing `/skillname` skips `PreToolUse`; that hook fires only on Claude's own calls to the tool.

**Inspecting shell commands embedded in a skill.** These injected commands appear in the skill's file as `` !`<command>` `` or in a ` ```! ` block, and they also run when a command such as `/security-review` loads. `PreSkillShellCommand` runs ahead of them.

**Keeping a secret off disk.** A blocking `UserPromptSubmit` hook doesn't achieve this. The rejected prompt can still land in the session transcript and the prompt history, whether or not the hook sets `suppressOriginalPrompt`.